To evaluate contextual embeddings (adding relevant context to each chunk before it is embedded for retrieval-augmented generation), a reader of Anthropic's cookbook guide follows the instructions in `evaluation/README.md` and uses the Promptfoo-based scripts in `evaluation/`. Files for examples and testing sit in `data/`, while the main tutorial is the notebook `guide.ipynb`. All of these paths belong to the `capabilities/contextual-embeddings` directory in the claude-cookbooks repository on GitHub.